**Questions and Answers on the Deliverables of saas-msa-review**

*What does the review produce?* The saas-msa-review skill in Anthropic's claude-for-legal repository directs Claude to write a memo in the vendor-agreement-review structure, privilege header included, and to add SaaS material after the standard playbook checks. The template has a Bottom line (sign, fight for X first, or walk), AI and machine learning rights, and findings on auto-renewal, price escalation, data exit, SLA, subprocessors and service changes. The SLA heading is skipped for a service that is not business-critical.

*How are findings rated?* Every SaaS-specific finding is scored on two axes. One is legal risk, from Critical through High and Medium to Low. The other is business friction: Blocks deals, Slows deals, Confuses customers or Invisible.

*Which rating leads when they diverge?* For data exit, auto-renewal and price escalation, business friction leads. The skill says these findings most often pair low legal risk with the highest friction, since an enforceable clause can still keep a customer from leaving or catch finance off guard at renewal.

*Why not rewrite a bad clause outright?* The skill treats a redline as a negotiation artifact. Replacing a whole clause is aggressive, throws away drafting that was fine and makes the counterparty re-read everything. Surgical edits show specific asks and get read, understood and accepted faster.

*What is the order of edits?* A word is changed before a phrase, as in "twelve (12)" becoming "twenty-four (24)", and a phrase before a sentence. A subclause is restructured before its sentence is replaced, and a sentence is replaced before the clause. Full replacement is reserved for cases where surgical markup would be harder to read than a fresh draft, and the transmittal then discloses it.